**Showing token usage in a Claude Code status line**

Token totals, window size and percent used or remaining reach a Claude Code status line script as `total_input_tokens`, `total_output_tokens`, `context_window_size`, `used_percentage` and `remaining_percentage`. A breakdown by category lives one level deeper, in `current_usage`: `input_tokens`, `output_tokens`, `cache_creation_input_tokens` and `cache_read_input_tokens`. Early in a session the two percentage values may be `null`, and the breakdown itself may be `null` too, so a default value is needed. All of these belong to the `context_window` object in the JSON on stdin.

```bash
jq -r '.context_window.used_percentage // 0'
```